Before a product team connects Claude to its document store, one of the developers is curious about how the connection is built. Does it take some separate route to the files, and do the folder access settings that the team already uses still count? The store is Egnyte.

According to its Claude marketplace listing at claude.com/marketplace/plugins/egnyte, the Egnyte MCP server, the component that gives AI agents tools for Egnyte content, "wraps Egnyte’s public APIs and enforces native permissions, compliance rules, and audit logging." The first half answers the design question: the server is a layer around the programming interfaces that Egnyte makes public. The second half names three things that the listing says the server enforces. These are native permissions, meaning Egnyte's own, along with compliance rules and audit logging.